Employees at an accounting firm are already signed in to their Windows laptops, and the desktop administrator wants to decide centrally whether Claude Desktop signs them in to Microsoft 365 with that same account.

Claude Desktop v2.26454.0 (2026-10-06) added `microsoftAuthDefaultAccount`, a managed configuration key for Microsoft 365 sign-in with the Windows account. It is an enum, and its two values are `enabled` and `disabled`. In an MDM deployment, where settings arrive through the registry or a plist, the administrator uses that key name directly. For a local file or bootstrap remote configuration, the same name goes inside the `authentication` object:

```json
{
  "authentication": {
    "microsoftAuthDefaultAccount": "enabled"
  }
}
```

Writing `"disabled"` there makes the opposite choice. The key first shipped in v2.26454.0, so the firm's laptops should be on that release or newer.